**The mixed SDK + REST warning in the `zoom-general` router**

The `zoom-general` router, described in the routing reference of the partner-built Zoom plugin (anthropics/knowledge-work-plugins), emits the warning "mixed SDK + REST intent; keep SDK as primary and use REST only for resource workflows" when a query mixes SDK and REST intent. The SDK skill stays primary in that case. In the TypeScript example, the check sits in `validateDecision` and fires when the REST signal appears together with a meeting-embed or custom-video signal (`s` holds the detected signals):

```ts
if (s.restApi && (s.meetingEmbed || s.customVideo)) {
  warnings.push('mixed SDK + REST intent; keep SDK as primary and use REST only for resource workflows');
}
```